**How a member learns whether their seat is Standard or Premium**

A member below the Admin role on a legacy seat-based Claude Enterprise plan won't find their seat type displayed in any part of Claude. The way to learn whether they hold a Standard or a Premium seat is to ask one of the organization's Owners or Admins. People in roles of Admin and above can look it up by opening Organization settings > Members and reading the value in the Tier column.